**The `authorization_code` grant in Claude Platform OAuth**

The `authorization_code` grant exchanges the code from the callback for tokens at the Claude Platform OAuth (beta) token endpoint, `https://auth.claude.com/v1/oauth/token`. The `POST` body holds the `code`, the same `redirect_uri` as the authorization request, the PKCE `code_verifier`, and three client authentication parameters. The client assertion is a JWT issued by the app's identity provider. A JSON body looks like this:

```json
{
  "grant_type": "authorization_code",
  "code": "<code from the callback>",
  "redirect_uri": "<same URI as the authorization request>",
  "code_verifier": "<PKCE code verifier>",
  "client_id": "<client ID>",
  "client_assertion_type": "urn:ietf:params:oauth:client-assertion-type:jwt-bearer",
  "client_assertion": "<JWT from the identity provider>"
}
```